At a publishing house, editors reuse one block of instructions for Claude and swap in the manuscript's ID by hand each time. Now and then someone forgets and sends last week's ID. Oskar, who looks after their Python document server, wants the ID filled in by code.

A prompt on a Model Context Protocol (MCP) server, which is a pre-written instruction template, can take arguments and interpolate them. Oskar writes the prompt text as an f-string containing `{doc_id}`, then returns it as a single user message. The function goes under his `@mcp.prompt` decorator:

```python
from mcp.server.fastmcp.prompts import base

def format_document(
    doc_id: str = Field(description="Id of the document to format")
) -> list[base.Message]:
    prompt = f"""
Your goal is to reformat a document to be written with markdown syntax.

The id of the document you need to reformat is:

{doc_id}
"""
    return [base.UserMessage(prompt)]
```

Whatever value is supplied for `doc_id` appears in the message for Claude.